An online bookshop moved its catalogue tagging to Claude Opus 5.6 and fixed the live endpoint first. The overnight bulk job and the step that measures request size still fail with a 400. Both reuse an old request template containing this line:

```json
"tool_choice": {"type": "tool", "name": "tag_book"}
```

That value forces Claude to call one named tool. Claude Fable 5.2 and 5.1, Claude Mythos 5.2 and 5.1, Claude Opus 5.6 and 5.5, and Claude Sonnet 5.6 and 5.5 reject it, along with `{"type": "any"}`. The restriction also covers `count_tokens` and Batches, which return the same 400: `tool_choice: type "tool" and "any" are not supported for this model.`

The shop needs to update the shared template everywhere, using `{"type": "auto"}` with a prompt instruction to call `tag_book`, and checking that a call was made.